Piano teachers using a practice-planning app want to read the recap that Claude keeps of a long lesson-planning chat. One of them asks for an edit button, so that she can reword the recap before the chat continues.

Showing it is easy, but the edited text cannot go back inside the block. On-demand compaction, a beta feature of the Claude API (header `compact-2026-09-04`), returns a block with a `type` and two other fields:

```json
{
  "type": "compaction",
  "content": "Summary of the conversation: ...",
  "signature": "EuYBCkQY..."
}
```

The `content` field is the summary in readable text, so the app can display it to the teacher. The `signature` field accompanies it. Later requests must include the block precisely as the API produced it, with the text untouched and the signature in place. The app should therefore present the recap as read-only and store the whole block.